**Missing refresh tokens or unnecessary issuance in MCP**

An absent refresh token, or a token issued without need, is what a Model Context Protocol (MCP) implementation may see when it skips the protocol's refresh token guidance. Both outcomes count as suboptimal behavior and not as failure, because the implementation keeps working. The guidance in question is SEP-2207, OIDC-Flavored Refresh Token Guidance, created on 2026-02-04, which names these consequences when discussing backward compatibility.